**My directory connector suddenly says "custom" and I never built one**

*Hi all, I'm pretty new to this. A while ago I added a connector straight from Claude's Connectors Directory, and today it's labeled as custom instead of showing up as the named connector I picked. I didn't touch anything. What happened?*

This happens when the provider updates the endpoint URL behind its Connectors Directory listing, meaning the address of the MCP server that the connector talks to. Your connector still points to the address it was installed with, so it no longer matches the updated listing. Claude therefore labels it as a custom connector rather than a named directory connector. The connection keeps working and your authentication is unaffected. To move to the updated endpoint, remove the connector, re-add it from the directory, and authenticate again when Claude prompts you.